**Q: My clicks in the assistant-ui Managed Agents quickstart seem to go nowhere. I suspect an old dev server is still alive on the same port. Can that really happen?**

Yes. The quickstart's setup guide in anthropics/claude-quickstarts warns that `next dev` will start next to a leftover server on port 3000, and the two silently split traffic. The symptoms are clicks that seem to do nothing or an SSE tail (the live event stream to the browser) that never connects.

This command should print exactly one PID:

```bash
lsof -ti:3000 -sTCP:LISTEN
```

If it prints more, kill the strays:

```bash
lsof -ti:3000 -sTCP:LISTEN | xargs kill
```

Keep the `-sTCP:LISTEN` flag. Without it, lsof also matches unrelated processes.